"How busy is the queue?" is the question Amara's manager asks at every weekly meeting of their small research lab. Amara maintains the lab's environment on the Claude API and would like summary numbers for a status report without reading through each job one by one.

The beta Environments API has an endpoint for this, called Get Queue Statistics. It returns statistics about the work queue for one environment:

```
GET /v1/environments/{environment_id}/work/stats
```

Amara puts her environment's ID in place of `{environment_id}` and sends a GET request. The path ends in `/work/stats`, which distinguishes it from List Work Items at `GET /v1/environments/{environment_id}/work`. That other endpoint lists the individual work items, the units of work held in an environment, while the stats endpoint reports on the queue itself. Since the request is scoped to a single environment ID, the figures describe that environment's queue.